**When I split work into Claude batches, should my chunking code count requests or measure bytes?**

It needs to do both. In the Message Batches API, one Message Batch (a group of Messages requests submitted together for asynchronous processing) can hold up to 100,000 Message requests or 256 MB, and the limit that you reach first is the one that applies. Short prompts can hit the request count while the payload is still under 256 MB. Large requests can fill 256 MB long before the count nears 100,000. Track a running count and a running size, and start a new batch before either one goes over.